**Live**, **In review**, **Test link only** and **Not approved** are the statuses in the Claude Console's **Sign-up with Claude** column, which you must check yourself because Anthropic doesn't email review results for this beta feature. **Live** means the **Continue with Claude** dialog box reaches users within about 2 hours, and you should test from your listing as soon as it appears. **In review** means Anthropic is reviewing the connector. **Test link only** confines the dialog box to the test page. For **Not approved**, ask Anthropic support why; you can request the review again.